Renata runs a three-person booking startup and has watched her hosting invoice grow every month. She wants someone to look across the whole project and tell her which large piece of work would pay off most.

Claude Code has a command for this: `/big-bets`, which is in public beta on some plans and is unavailable in organizations with the HIPAA configuration. It has Claude find high-value jobs and rank them. Renata can enter it at the Claude Code prompt or in a new cloud session at claude.ai/code, and she needs access to auto mode for it to work. Because her goal is specific, she adds a prompt after the command to focus the search:

```text
/big-bets cut our cloud bill
```

An idea can go after the command in the same way as a goal.